**In a Zoom Meeting SDK Windows project, I think the audio header has to come before the participants header. Is that correct?**

Correct. The Windows Meeting SDK skill in the partner-built Zoom plugin, part of Anthropic's knowledge-work-plugins repository, requires `meeting_service_components/meeting_audio_interface.h` to be included before `meeting_service_components/meeting_participants_ctrl_interface.h`, and says build errors result otherwise. Both come after `<zoom_sdk.h>` in the skill's full order:

```cpp
#include <windows.h>      // MUST be first
#include <cstdint>         // MUST be second (SDK headers use uint32_t)
// ... other standard headers ...
#include <zoom_sdk.h>
#include <meeting_service_components/meeting_audio_interface.h>  // BEFORE participants!
#include <meeting_service_components/meeting_participants_ctrl_interface.h>
```